**`add_duration_to_datetime`**

`add_duration_to_datetime` is a Python tool function in the reminder example of the Claude Academy course on Claude with Google Cloud's Vertex AI. It adds a duration to a date and time, accepting seconds, minutes, hours, days, weeks and months as units. Its return value is a formatted datetime string. For 177 days after January 1st, 2050, the tool result was "Monday, June 27, 2050 12:00:00 AM".